Gabriel likes the idea of an agent that reacts to new pull requests, but he has nowhere to host a public callback endpoint. He worries that dropping it means rebuilding the GitHub integration. The GitHub example in SEP-3415, the MCP Events extension (created 2026-10-05), shows that the upstream leg, from GitHub to the MCP server, is identical in all three delivery modes.

With push, Gabriel's client calls `events/stream` where the webhook version calls `events/subscribe`. The forward proxy and the keepalive refresh both disappear, and the event arrives as a single `notifications/events/event` from the server to the client SDK. With poll, the subscribe call and the proxy are dropped. The SDK loops `events/poll` with the subscription inline, and the event comes back in the poll response. Delivery modes are advertised per event type, so the server has to list the one he wants.